**`agents/<agent-name>/agent.md`**

`agents/<agent-name>/agent.md` anchors an alternative layout accepted by the Anthropic CLI's `ant apply`: one directory per Managed Agents agent. Its companion files sit next to it, and `vault.yaml` must contain `type: vault`. Any file named for its kind alone takes the directory's name.

```
agents/summarizer/agent.md
agents/summarizer/environment.yaml
agents/summarizer/vault.yaml                # type: vault
agents/summarizer/deployment-nightly.yaml   # deployment-<name>.yaml
```